An operations engineer at an online shop wants an agent to run on a fixed timetable and asks whether he has to build his own timer around it. The CLAUDE.md of the anthropics/launch-your-agent repository says scheduled deployments are native to Claude Managed Agents. A scheduled deployment puts an agent on a clock, and it is created with this request:

```
POST /v1/deployments
```

The schedule is given as a cron expression plus a timezone. To test the deployment, the `launch-your-agent` skill uses a manual `/run` call. The project file also notes that `-X POST` is given explicitly. For the engineer, the steps are to create the deployment with cron and timezone, then trigger `/run` by hand to check it.